Two steps stand between a file on local disk and a Managed Agents session that has it. First the Java program uploads the file and gets back an object carrying a file ID. Then it names that ID in a resource on the session. In the Anthropic Java SDK, the upload is the beta call `client.beta().files().upload(...)`, fed a `FileUploadParams` that holds a `Path`, and the resource class is `BetaManagedAgentsFileResourceParams`.

```java
// Step 1: upload
var file = client.beta().files().upload(FileUploadParams.builder()
    .file(Path.of("data.csv"))
    .build());

// Step 2: reference file.id() on the session
var session = client.beta().sessions().create(SessionCreateParams.builder()
    .agent(agent.id())
    .environmentId(environment.id())
    .addResource(BetaManagedAgentsFileResourceParams.builder()
        .fileId(file.id())
        .mountPath("/data.csv")
        .build())
    .build());
```